SEP-1699, a Model Context Protocol proposal created on 2025-10-22, addresses an old client connecting to a new server that may disconnect at will on the Streamable HTTP transport. It finds no backward incompatibility on one condition: the client already implements proper resuming logic for server-sent events (SSE). The client should interpret the at-will disconnect as it would a network failure, and the `retry` field belongs to the SSE standard. SEP-1699 is Final and historical, and the current MCP specification is authoritative.